**Design note: who controls desktop extensions on Team and Enterprise plans**

Desktop extensions are installable .mcpb packages that add local MCP (Model Context Protocol) servers to Claude Desktop. Access to them is governed at two layers, and one layer wins over the other.

The in-app layer belongs to Owners and Primary Owners of Team and Enterprise plans. They hold two controls. The first turns public desktop extensions on or off, with an allowlist determining which specific extensions members can reach. The second uploads custom extensions so that the team can install them with one click. Together these let an organization shape its registry to contain only the extensions its team needs.

Custom uploads cover organization-specific workflows that are absent from the public directory. The path in Claude Desktop is Settings > Extensions, then "Advanced settings", then the Extension Developer section, where "Install Extension…" accepts the .mcpb file.

The system layer consists of enterprise policy controls applied at the user-machine level. These override every in-app control, both blocklist and allowlist. An organization that intends to manage extensions inside the app must therefore keep two policy settings from being "false":

```
isDesktopExtensionEnabled
isDesktopExtensionDirectoryEnabled
```

That condition is what lets the allowlist populate the available registry.

When a member reports a permission or security error, verify that organizational policy enables desktop extensions. The operating system is the other place to look: System Preferences > Security & Privacy on macOS, or Claude Desktop's access to the required directories on Windows and Linux.